What remains wrong in a podcast show-notes generator on the Claude API is a sprinkle of small things: one garbled guest title, two missed timestamps, an odd heading. The developer is tempted to write a sweeping prompt overhaul just to make the eval score move.

In eval hill-climbing, meaning rounds of change and remeasurement against a fixed eval, this situation counts as a stall. A fix cannot gain more than its failing cases lose, and none of these behaviors loses enough to clear the noise floor, the amount the score varies by chance. The right response is to leave the change uninflated and categorize the failures now. The round's status message should also offer the user more reps (repeated runs of each case) or more cases, since those are what lower the floor. The eval set and budget change only after going back to the user.